Self-service deflection rate measures the percentage of potential support tickets that are resolved through self-service options before they enter the routing system. Higher rates indicate effective pre-routing triage. Aim for 20–30 percent; top performers achieve 40 percent or higher. The metric is one of the general success criteria that can accompany ticket routing with Claude, and it can be useful whether or not a large language model is involved.